A moving company's estimate agent has an orchestrator that claims each job and then starts a new container for it. The container receives the session and work IDs but nothing that authorizes it to report progress or update saved notes about the move.

The missing piece is the work-item `secret`. In Claude Managed Agents self-hosted environments, Anthropic issues this per-session value on the claimed work item; it posts that session's events and reads and writes the session's attached memory stores. In the sandbox-per-session pattern, delivering it is the orchestrator's job, in one of two ways:

- Forward it into the container as `ANTHROPIC_WORK_SECRET`, which `EnvironmentWorker`'s single-item method (`.handle_item()` in Python) falls back to.
- Pass it explicitly as `work_secret=` (Python), `workSecret` (TypeScript) or `WorkSecret` (Go).

Only the container serving that session should receive it. Baking it into an image, writing it to a shared volume or logging it are all ruled out.